Passing on the second try does not count as passing, by default, in a Claude app eval. Unless the developer deliberately decides otherwise, that case is still a fail. Any runner able to repeat failed cases must also state clearly whose grade, transcript and usage end up in the results, the first attempt's or a later one's. These rules are the runner's case-retry semantics, and the default among them is strict per-attempt scoring.